**Design note: an administration tool for a Claude Enterprise organization**

*Scope.* The tool manages people in a Claude Enterprise (claude.ai) organization through the Admin API. User management there is in beta for all Claude Enterprise organizations as of July 14, 2026. It covers listing members, looking up a member by email address, changing a member's role, removing members, sending and withdrawing invites, and managing groups along with their membership. For custom roles, the beta offers reading.

*Headers.* The HTTP client has two request paths. Group and custom-role requests attach `anthropic-beta: ce-user-management-2026-07-13`, because they require it. Member and invite requests are sent without a beta header.

*Reporting component.* A component that only produces membership reports makes `GET` requests. An Admin API key with the `read:org_audit` scope can call every user-management `GET` endpoint, so such a key covers that component's needs.

*Key lifetimes.* Any API key or Admin API key created on the Claude Console's API keys or Admin keys page can be given an expiration at creation. The options are a preset, a custom duration, or **Never**. The option arrived on July 8, 2026 and left existing keys unaffected, so the design does not assume that older keys gained an expiration.

*Preservation events.* If the tool also displays Access Transparency events, it should handle `cmek_preserve`, the event for CMEK content preservation. The preservation reason codes include `policy_violation_investigation` and `csae_report`. An event is written when a human reviewer initiates the preservation and also when an automated safety pipeline does. The display therefore should not label an event as human-initiated merely because it exists.